**Q: Batches just wrap normal Messages calls, so I should be able to share one params object between my live Claude path and my batch path in Java. Yes?**

No, the Anthropic Java SDK uses a different type for each. Live Messages API calls are described by `MessageCreateParams`. Inside the Message Batches API, the message settings of each request are a `BatchCreateParams.Request.Params`, and `Request.Builder.params(...)` takes that type only. A `MessageCreateParams` is not accepted there.

Build the batch version separately:

```java
BatchCreateParams.Request.builder()
    .customId("request-1")
    .params(BatchCreateParams.Request.Params.builder()
        .model("claude-opus-5-6")
        .maxTokens(16000L)
        .addUserMessage("Summarize climate change impacts")
        .build())
    .build();
```

What you can share is the raw input, such as the model name and prompt text, fed into two builders. `BatchCreateParams` is imported from `com.anthropic.models.messages.batches`.